**Q: I've been trying to get `/v1/organizations/cost_report` to split Claude Code spend by person. Which `group_by` does it?**

Neither of its groupings will: that legacy endpoint groups by workspace or description. Per-user Claude Code costs come from the Usage and Cost Analytics API, which is in beta. Call its cost endpoint with these query parameters:

```text
products[]=claude_code&group_by[]=actor
```

The first parameter limits results to Claude Code, and grouping by `actor` produces the per-user breakdown. If you want cost by API key, group by `api_key_id` in place of `actor`. A second option is the Claude Code Analytics API, which provides per-user estimated costs together with productivity metrics.